Strategic decisions create a container, and tactical interactions fill it. Claude Academy's Teaching AI Fluency course uses this image to explain how its two loops nest. The strategic direction that forms the container is the work of the Delegation-Diligence loop. The rich, iterative exchanges with AI that occupy the container belong to the Description-Discernment loop.